# Worked Example: From Zoom Marketplace Credentials to a Loaded JWT

A developer building a Windows app on the Zoom Meeting SDK needs a JWT (JSON Web Token) before joining any meeting. This example follows the Windows authentication guide in the Zoom plugin, a partner-built plugin in Anthropic's knowledge-work-plugins repository.

First, the developer opens the Zoom Marketplace at https://marketplace.zoom.us/ and goes to "Develop" → "Build App" → "Meeting SDK". The "App Credentials" tab shows two values: the SDK Key (Client ID) and the SDK Secret (Client Secret). The token itself comes from the built-in JWT generator or is created manually.

Next comes a visual check. According to the guide, a valid token runs 200-500 characters, begins with `eyJ`, and has three parts separated by two periods.

The token then goes into `config.json`, shown here with placeholder values:

```json
{
  "sdk_jwt": "eyJhbGciOiJIUzI1NiIsInR5cCI6IkpXVCJ9...",
  "meeting_number": "1234567890",
  "passcode": "meeting_password"
}
```

The guide's `LoadJWTFromConfig` function reads that file:

```cpp
#include <json/json.h>
#include <fstream>

bool LoadJWTFromConfig(std::wstring& jwt_token) {
    std::ifstream f("config.json");
    if (!f.is_open()) {
        std::cerr << "ERROR: config.json not found" << std::endl;
        return false;
    }

    Json::Value config;
    try {
        f >> config;
    } catch (const std::exception& e) {
        std::cerr << "ERROR: Failed to parse config.json: " << e.what() << std::endl;
        return false;
    }

    if (config["sdk_jwt"].empty()) {
        std::cerr << "ERROR: sdk_jwt not found in config.json" << std::endl;
        return false;
    }

    std::string jwt_str = config["sdk_jwt"].asString();
    jwt_token = std::wstring(jwt_str.begin(), jwt_str.end());
    return true;
}
```

After the app passes the token to `SDKAuth`, the SDK reports an `AuthResult` code through a callback. Code 0, `AUTHRET_SUCCESS`, means the app can continue to join the meeting. Code 1, `AUTHRET_KEYORSECRETEMPTY`, means the SDK Key or Secret is empty, and the recommended response is to check the JWT token.